`for event in stream:` iterates the object returned by `client.messages.stream()` in the Claude API Python SDK and yields events. Each event has an `event.type` that code can branch on. The pattern is useful because a response may contain text, thinking blocks or tool use, and each kind needs its own handling.

```python
with client.messages.stream(
    model="claude-opus-5-6",
    max_tokens=64000,
    messages=[{"role": "user", "content": "Analyze this problem"}]
) as stream:
    for event in stream:
        if event.type == "content_block_start":
            print(event.content_block.type)
```